An opening balance, money owed to the business, money it owes, and regular fixed costs are what a ledger contributes to a cash forecast. The opening figure is the bank and cash balances with their as-of date, though MYOB holds none. Receivables come from the AR (accounts receivable) aging report: customer name, invoice amount, invoice date, due date, days outstanding. Payables (AP) supply vendor name, amount due and due date, and recurring costs include rent, payroll and subscriptions. Anthropic's Small Business plugin specifies this ledger pull in its cash-flow-snapshot skill.